Staff at a board game café ask an assistant which games are on the shelf, and it also updates a text file of house rules. The developer has started two separate handlers, one for his own shelf lookup and one for Anthropic's file-editing tool, expecting them to work differently.

A single flow covers both on the Claude API. The shelf lookup is a user-defined tool, and `text_editor` is an Anthropic-schema tool, meaning that Anthropic publishes its schema. Both are client-executed, and the execution model is identical:

1. Find the `tool_use` block in the response.
2. Read the tool name and the JSON object of arguments from it.
3. Run the matching operation in the café's code.
4. Send the output back in a `tool_result` block on the next request.

Only step 3 differs between the two tools, since one queries the shelf and the other edits a file.